**Covering a domain and its subdomains in Claude Tag**

Matching both a site and everything beneath it takes two items in a Claude Tag Bundle's allow or block entry. The wildcard form reaches subdomains however deeply nested, yet skips the bare name, while the bare name matches nothing else.

```json
{
  "match": {"hosts": ["example.com", "*.example.com"]},
  "action": {"type": "allow"}
}
```

A lone `*` in an allow entry matches all hosts. Leave out `https://`, port numbers and paths, which a host can't include. These values go in `match.hosts` in the Claude Tag API, in beta for Claude Enterprise organizations.